# How to keep a Claude API tool loop going after `end_turn`

With async tools on the Claude API, a custom tool call that you answered with a running result (`"status": "running"`) remains open until you send its final result. Results sent after that first answer are called late results. On a model that supports async tools, Claude may end its turn while such a call is open, perhaps to report on a different call or to reply to the user. You then see a `stop_reason` of `end_turn` and no tool call. A loop that exits at this point never delivers the result, so continue until no call is running.

1. **Inspect the response before storing it.** Its `content` can have no blocks at all. Keep an empty response out of `messages`. The API would accept it with a late result after it, but Claude might then call the `wait` tool and not report the result.
2. **Wait for output.** Pause until one of the running calls has a result to send. Claude made no `wait` call this time, so there is none to answer.
3. **Bound the wait yourself.** Pick a limit that exceeds the time your slowest tool takes. Once it passes, end the calls.
4. **Watch for user input.** When the user writes and no result is ready, send the message normally, and the call stays running. When a result is ready, place it ahead of the user's text in one message. On Claude Haiku 5.5, send the result alone first and the text after Claude's response.
5. **Deliver the late results** in a `user` message.
6. **Repeat.** Claude's next response can call tools or end the turn once more.

After a non-empty response, step 5 can be as small as this:

```json
{ "role": "user", "content": [
  { "type": "tool_result", "tool_use_id": "toolu_01", "content": "227 passed, 1 failed: test_login" }
] }
```